`xhigh` is one of the effort levels at which Claude Opus 5.5 can run; effort is the Claude Platform setting that exchanges cost for intelligence. Anthropic measured `xhigh` in one run on its SWE-bench Pro subset of coding problems and compared it with `high`. Claude Opus 5.5 scored about 1.4 points higher at `xhigh`, and it cost 2.5 times as much as at `high`. The ratio was computed from unrounded costs.